The `--features` flag of `cargo add` is what turns on a Cargo feature of the Anthropic Rust SDK (beta). Each feature is a named optional part of the `anthropic` crate: `admin` holds the Admin API, `opentelemetry-0_33` holds OpenTelemetry spans, `test-util` holds the mock client, and `bedrock`, `aws`, `vertex`, `google-cloud` and `foundry` hold the cloud platform clients. The general form and one filled-in example look like this:

```bash
cargo add anthropic --features <feature>
cargo add anthropic --features test-util
```